**What should I log to evaluate a preserved-thinking fix on Claude Haiku 5.5?**

Record two things for each conversation: whether it broke, and at which turn. Preserved thinking, the Claude API check that a replayed `thinking` block still matches the conversation in its `signature`, is measured in conversations that keep their reasoning. Requests that pass are the wrong unit, because one stale block fails again on every later request that replays it, which inflates a per-request tally. Comparing the per-conversation count before and after your change tells you whether the fix worked, and the turn number shows where a remaining break begins.